**Google Cloud has a "Google managed" and an "Anthropic managed" flavor of Claude Models. Different IDs for Mythos 5.1?**

One ID covers both. For Claude Mythos 5.1, the string `claude-mythos-5-1` is used without any prefix on four platforms:

- Claude API
- Claude Models on Google Cloud (Google managed)
- Claude Models on Google Cloud (Anthropic managed)
- Microsoft Foundry

A single configuration value can therefore serve all four. Amazon Bedrock is the place where that value changes, because its IDs for this model carry a prefix such as `anthropic.`. Keep in mind that Claude Mythos 5.1 is available only to organizations verified through one of Anthropic's verification programs, so knowing the ID is useful once your organization has been verified.